Visitors to Henrik's bicycle shop website rarely know what to type. They write things like "something for my commute, it's hilly," and his current assistant, which needs frame size, budget and bike category filled in first, cannot start without those values.

The assistant he has is a workflow, a predefined series of calls to Claude, and a workflow requires knowing the exact inputs to the flow. An agent handles vague openings differently. In this pattern Claude is given basic tools and plans how to use them, and agents can create their own inputs based on user queries and ask for more input when needed. With a catalogue search provided as a tool, the agent can form search terms from the commuter's sentence and ask about budget if that is missing. Henrik should expect more difficult testing than with his workflow.